Not every shell command stays confined once Bash sandboxing is on in Claude Code. The sandbox restricts the folders that Claude's commands can write to and the hosts they can reach, yet certain commands can run outside it, where none of those restrictions apply. Commands you exclude yourself are one such case. You name them with patterns in the `sandbox.excludedCommands` setting.